**Q: Two `/pre-meeting` runs, same household, same day. What happens to the saved portfolio name?**

The second one gets a short distinguishing suffix, and the first portfolio is left untouched. In Anthropic's Claude for Financial Advisors plugin, the `/pre-meeting` skill names a new portfolio in the portfolio analytics platform (for example BlackRock Advisor Center) `"{Household Name} — Pre-Meeting {YYYY-MM-DD}"`, so two saves on one date would otherwise collide. According to the skill, names must be unique among the advisor's saved portfolios and saved households, and they are compared trimmed and case-sensitively. The skill tells Claude to resolve the clash with the suffix rather than by overwriting the earlier save.